`agents.update()` treats the stored `multiagent` block of a Claude Managed Agents (beta) agent according to what the request contains. If the request has no `multiagent` at all, the block is kept in full. If the request carries a block with a different type from the stored one, the new block replaces the entire old block and nothing is merged. Level-by-level merging happens in the remaining case, where a `multiagent_20261001` block is sent to an agent that already has that type.